If the **Encryption key** setting is missing after you select a workspace on the Claude Console's Data retention page, your Claude Platform organization may need one more choice: **Standard data retention**. Making it reveals the setting for attaching a customer-managed encryption key (CMEK). You also click **Accept** on the data retention terms following **Save**. Both extra actions apply to organizations with legacy zero data retention, abbreviated Legacy ZDR.